**As the administrator, what's my whole checklist before developers can run `cma-server-admin login` on self-hosted Claude Managed Agents?**

You have three jobs. Register a native ("public") application in your identity provider. Next, open the server's settings file, find your provider's issuer entry under `auth.issuers`, and add two fields to it:

```yaml
login_client_id: 0oa1b2c3d4e5f6g7h8i9
login_scopes: [openid, cma-server.access]
```

Those values are examples. `login_client_id` identifies the application you registered, and `login_scopes` names the scopes your provider needs in order to issue a token whose `aud` claim appears in the entry's `audiences` list. Finally, restart your servers.

From there the work passes to developers, who each log in and set `ANTHROPIC_BASE_URL` to the server's URL so that the `ant` CLI talks to your server.